`sessions.delete()` and `sessions.archive()` in Claude Managed Agents can fail when called immediately after a `session.status_idle` event. The SSE (server-sent events) stream emits that event slightly before the session's queryable status reflects it. A client that breaks on idle and makes either call at once will intermittently get a 400 with the message "cannot delete/archive while running." This timing gap is known as the post-idle status-write race, and polling the session's status before the call avoids it.